**Standard data retention** is the option that a Claude Platform organization with legacy zero data retention (Legacy ZDR) must select for a workspace before attaching a customer-managed encryption key (CMEK). On the Claude Console's Data retention page, choose the workspace and then this option, and the **Encryption key** setting appears. After picking the key and clicking **Save**, click **Accept** on the data retention terms. Attaching the key can't be undone.